`tool_use_id` and `custom_tool_use_id` are the keys by which the Claude Managed Agents (beta) server routes a client's reply to the right subagent thread in a multiagent session. A subagent's request is cross-posted to the primary thread. The client approves or denies a paused call with `user.tool_confirmation`, which carries `tool_use_id`, and returns a custom tool's output with `user.custom_tool_result`, which carries `custom_tool_use_id`. The reply does not include `session_thread_id`, even though the request had one.